A plant controller has set aside developer time to link his inventory software to Claude, assuming custom code is unavoidable. The custom-connector skill in Anthropic's Claude for Manufacturing plugin first checks whether a connection already exists. Its access ladder has seven tiers, and the top two are an MCP server shipped by the vendor (Tier 1) and one from the community (Tier 2). If the controller's system lands on either, nothing gets built. The whole output is a set of setup instructions for the customer's admin, because a vendor or community MCP that already exists is "a setup task, not an engineering one." The skill calls these instructions the most common and most valuable output it produces, and notes that vendors have often shipped an MCP server quietly, without announcing it where customers would see.